**Native messaging host file in Brave and other Chromium browsers**

`com.anthropic.claude_code_browser_extension.json`, Claude Code's native messaging host configuration file for Chrome integration, is also read by Chromium-based browsers other than Chrome and Edge. Each reads the same file from its own configuration directory, which is named after the browser, and on Windows each has a separate registry key. Brave illustrates the pattern:

```text
macOS:   ~/Library/Application Support/BraveSoftware/Brave-Browser/NativeMessagingHosts/
Windows: HKCU\Software\BraveSoftware\Brave-Browser\NativeMessagingHosts\
```